# Reading a reviewed pull request, annotated

A developer opens a GitHub pull request that Code Review has just finished with. Code Review is the Claude feature, offered on Team and Enterprise plans, that reviews pull requests. The review found problems, and this is what the developer sees.

**Inline comments.** Each finding is attached to the lines it affects, and the findings are ranked by severity.

**The review body.** A summary of the findings appears here.

**The check run.** One check carries the name **Claude Code Review**. Its details list the findings.

## Where these comments came from

The work happened on Anthropic infrastructure in four stages. In Find, several agents examined the diff and the code around it in parallel. Verify then compared their candidate findings with the code and filtered out false positives. During Rank, the surviving findings were deduplicated and sorted by severity. Post delivered the results to the pull request. The comments on the page are therefore the findings that passed verification, though the review is done by AI and may have missed other bugs or vulnerabilities.

## What the review didn't do

The developer finds no approval from the review and no block. By itself, a Code Review review does neither, whatever it finds. A team that wants the review's result to decide who has to approve the pull request sets that up with a Claude Approvals policy file.